**Q: A teammate deleted the message that started our Slack thread, and now Claude won't answer in it. Can we get it going again?**

Not in that thread. When someone deletes a thread's first message, Claude Tag stops working there and the session closes. To continue, start a new thread.

The closed session is archived, which means Claude stops using it but it isn't deleted. Its transcript is kept, including the deleted first message. An archived session keeps the full transcript until the channel's or workspace's data is deleted, a retention period for sessions deletes it, or it's deleted through the Compliance API. Deleting a reply works differently: Claude isn't notified and keeps responding in the thread.